**Four views inside the full viewer's report**

`build-report.mjs`, the full viewer used by the claude-api skill's `/claude-api hillclimb` eval loop, writes one self-contained `report.html` into the flow directory, `.claude/hillclimb/<flow>/`. The file offers these views of the run:

- an exec-summary table
- trend charts
- side-by-side transcript comparison
- the diffs for each round

These views let a user inspect visually how each change to a Claude-powered app affected its eval results.